**Must I retype a published write-up as interview answers?**

*There's a page online laying out the agent I want to build with Claude Managed Agents. I assumed I'd have to paraphrase it when onboarding asks me to describe the job.*

Skip the paraphrasing and give the command the page's address. Put the URL right after the subcommand:

```
/claude-api managed-agents-onboard https://...
```

When a URL follows `managed-agents-onboard`, the page it names replaces the interview, and onboarding to Claude Managed Agents, Anthropic's hosted agent product, proceeds from that page. The interview is what you get when the command has nothing after it. A quickstart template name in the same position, such as `deep-researcher`, selects a ready-made template instead.